`keep: "all"` on `clear_thinking`, a context editing setting, preserves the stability of the advisor-side cache in the Claude API's beta advisor tool. Any other `keep` value shifts the transcript quoted to the advisor model on each turn, which causes cache misses. Only cost suffers; the quality of the advice is unaffected. When thinking is on and `clear_thinking` is not configured explicitly, Opus models before Claude Opus 4.5, Sonnet models before Claude Sonnet 4.6 and Haiku models through Claude Haiku 4.5 trigger this through their default, `keep: {type: "thinking_turns", value: 1}`.